The `product` grouping on Claude Enterprise Analytics API cost and usage reports yields `product: null` for anything that isn't attributed to a known product. Part of the usage and cost from the most recent hours can land in those rows. Such recent activity has no user yet either, which keeps it out of `user_usage_report` and `user_cost_report`. A later data refresh fills in the product and, where a user exists, the user.